**Design note: persistence for a knowledge graph built with Claude**

*Context.* The Claude Cookbook's Python knowledge graph pipeline keeps entities as nodes and typed relations as edges in NetworkX, entirely in memory. Its demonstration corpus has six documents, while production graphs are built from thousands.

*When to move.* NetworkX holds up to a few hundred thousand edges. Past that size the options are a property graph, such as Neo4j or Neptune, or Postgres. The migration touches the persistence layer alone, since extraction and resolution code carry over without edits.

*Relational layout.* Three tables cover the schema:

```
entities(id, name, type, summary)
relations(source_id, target_id, predicate)
aliases(entity_id, alias)
```

*Writes.* When a document arrives, its extracted entities are resolved against the canonical entities already in the graph. They are not resolved among themselves. Only edges that the graph lacks get added.

*Summaries.* The pipeline uses `claude-sonnet-5-5` to write profiles for hub nodes. Each profile draws on every document that mentions the entity and includes structured time ranges and traceable key facts. Regenerate a profile only after a material change in that entity's set of source documents.

*Reads.* To answer a multi-hop question, one whose answer chains several facts, the pipeline serializes a subgraph as text with one edge per line and sends it to `claude-sonnet-5-5`:

```python
lines = [f"({s}) --[{d['predicate']}]--> ({t})" for s, t, d in sub.edges(data=True)]
```

In this line `sub` is the NetworkX subgraph around a chosen node. Each line needs a source, a predicate and a target, which match the columns of `relations`. The model cites individual edges in its answer, so claims rest on the stored graph instead of on pretraining.